The **Egress** list, the firewall allowlist exported from the in-app configuration window of Claude Desktop on third-party (3P), is a starting point that may need additions. Add hosts for each of these that applies to your devices: optional features, including hosts the list can leave out; in-app AWS sign-in; an AWS profile using IAM Identity Center; a credential helper, meaning the hosts its script calls; the Enterprise Admin Console; security updates for the virtual machine of tasks; certificate checks on Windows; and, for earlier Claude Desktop versions, the Sentry hosts plus the earlier update hosts and ports.